A `tfcompat` finding, as printed by the breaking-change tool in anthropics/terraform-provider-anthropic, has a first line followed by indented lines:

```
✗ reference  anthropic_beta_agent  [validate] — parts/output.t0_49
      tools.agent_toolset_20260401.configs.name — Unsupported attribute: This object does not have an attribute named "name".
```

Four items appear on the first line: the kind, the resource type, the stage, and the file. The indented lines hold either Terraform's message or the values that differ.